An employee back from time off can run `/enterprise-search:digest --weekly` for a summary grouped by project. Someone who needs a topic expert can ask who knows about it and get names drawn from message history and doc authorship. A person unsure when a choice was made can search for the date of the decision. These three scenarios, all with invented details, are the example workflows in the README for Enterprise Search, a plugin in Anthropic's knowledge-work-plugins repository.